YAML frontmatter and a Markdown body are the two parts of `SKILL.md`, the one file that a basic Agent Skill needs. The frontmatter is enclosed by `---` lines at the top and carries the Skill's metadata, `name` and `description`. The Markdown below it holds instructions for Claude, for example an overview and a quick-start code sample.

````markdown
---
name: pdf-processing
description: Extracts text and tables from PDF files, fills forms, and merges documents. Use when working with PDF files or when the user mentions PDFs, forms, or document extraction.
---

# PDF Processing

## Quick start

Extract text with pdfplumber:
```python
import pdfplumber
with pdfplumber.open("file.pdf") as pdf:
    text = pdf.pages[0].extract_text()
```
````